**Q: I've done payroll for years, and blended rates are where tools tend to slip. How does the payroll-prep skill in Anthropic's Small Business plugin figure overtime when someone has two rates in one week?**

It uses a weighted average. When a person's rate changes mid-week, the skill's overtime rules base the overtime premium on the weighted average rate for that week, unless the owner specifies otherwise. A person who works at two rates in the same week, such as a shop rate and a field rate, is handled the same way. In that case the rules add a disclosure step: the skill is to say which rates went into the weighted average.